Literal angle-bracket placeholders turn up in a key policy that a museum sends back to the maker of its audio-guide scripting tool. The museum's engineer also asks where the key details should go. The tool's maker had passed along Anthropic's template unedited.

For Enterprise Frontier Safeguards (EFS) on Claude Platform, `customer-key-setup.md` is a template that tells a customer how to create its own encryption key. The platform company edits it in three places before sending it:

1. Every `<ORGANIZATION_UUID>` becomes the ID of the organization that carries the customers' traffic, without the `org_` prefix.
2. Every `<USER_PROFILE_ID>` becomes this customer's user profile ID, the approved profile created when the customer was onboarded.
3. The company adds where the customer should send the key details.

The placeholders occur both near the top and inside the AWS policy block, so each occurrence needs replacing.